**`ANTHROPIC_BASE_URL` with `CLAUDE_CODE_GATEWAY_HINT_HEADERS` in one file**

`ANTHROPIC_BASE_URL` and `CLAUDE_CODE_GATEWAY_HINT_HEADERS`, set together in a single managed settings file or MDM profile, let an administrator control which host gets Claude Code's managed settings checksum when a custom base URL is in use. The checksum is the `sha256:` hash in the `x-claude-code-managed-settings-checksum` header (Claude Code v2.1.327 or later), and it is sensitive. An example `managed-settings.json`:

```json
{
  "env": {
    "ANTHROPIC_BASE_URL": "https://llm-gateway.example.com",
    "CLAUDE_CODE_GATEWAY_HINT_HEADERS": "1"
  }
}
```